**Q: I've been tracking the latest version of an experimental MCP extension's repo, assuming updates stay compatible. Is that safe?**

It isn't. Two revisions of an Experimental extension to the Model Context Protocol need not be compatible with each other, so following the newest state of the repository can break your implementation. Implementers should pin to a specific tag or commit instead.

Incompatible revisions are not the only risk. The Core Maintainers keep oversight of experimental extensions, and that oversight includes the power to archive an extension or remove it. An Experimental extension you depend on today may therefore change in an incompatible way or stop existing altogether, so plan your implementation around both outcomes.